# Extended Thinking in the Claude API: What the Response Contains

Extended thinking is an advanced reasoning feature that gives Claude time to work through a complex problem before it produces its final response. The Claude Academy course "Building with the Claude API" compares it to scratch paper that the developer can read. Because the reasoning behind the answer is visible, the feature adds transparency, and it often results in better quality responses.

Enabling the feature changes the shape of the assistant message. An ordinary reply is a simple text block. A reply with extended thinking is a structured response in two parts:

1. A **thinking block**, which holds the reasoning process.
2. A **text block**, which comes after the thinking block and holds the final answer.

Suppose a server sends the prompt "Write a short guide on recursion". The assistant message opens with Claude's reasoning about the task in a thinking block, and the guide itself, titled "A Guide to Recursion", follows in the text block.

The thinking block also carries a **signature**. This is a cryptographic token that ensures the thinking text has not been modified. Its purpose is security: it stops developers from tampering with Claude's reasoning, since altered reasoning could potentially lead the model in unsafe directions.

Readable reasoning does not arrive every time. When internal safety systems flag Claude's thinking process, the response contains a **redacted thinking block** in place of the readable text. An application that uses extended thinking therefore has to expect reasoning in either a readable or a redacted form.